**Memo to a technical lead: can the catalog project stay in Java?**

You asked whether our product-catalog work with Claude can be built in Java. Here is what the Claude API Java SDK offers against each item on your list.

**Calling the Claude API.** Supported.

**Tool use with annotated classes.** Supported, with the qualification that it is in beta. The plan should label it that way.

**Agent SDK.** There is none for Java yet. Any part of the design that assumes one needs another approach.

**Bulk processing with the Batch API.** The types exist, in a dedicated subpackage of the non-beta messages package: `com.anthropic.models.messages.batches`. It contains `BatchCreateParams`, `MessageBatch`, `BatchResultsParams` and `MessageBatchIndividualResponse`. A wildcard import of `com.anthropic.models.messages.*` will not pick them up, since Java treats the subpackage separately.

**JSON and stream types.** `JsonValue`, `JsonField` and `JsonSchemaLocalValidation` are in `com.anthropic.core`. `StreamResponse` is the one to watch, because its package has an extra segment, `http`.

**Error handling.** The SDK has typed exceptions in `com.anthropic.errors`, so our code can catch `RateLimitException` or `NotFoundException` by class.

A sample of the imports that the bulk module and its shared utilities would carry:

```java
import com.anthropic.models.messages.batches.BatchCreateParams;
import com.anthropic.models.messages.batches.BatchResultsParams;
import com.anthropic.models.messages.batches.MessageBatchIndividualResponse;
import com.anthropic.core.JsonValue;
import com.anthropic.core.JsonSchemaLocalValidation;
import com.anthropic.core.http.StreamResponse;
import com.anthropic.errors.AnthropicServiceException;
```

My recommendation is to proceed in Java for everything except the Agent SDK item.